Members of a fitness coaching app who upgrade mid-chat should unlock a meal-logging tool right away. The first attempt sent an update containing only the new tool, and the coach lost the tools it already had.

With Claude Managed Agents, `sessions.update()` treats the `tools` array as a complete replacement, so adding one tool to an existing session takes three steps:

1. `GET` the session to read its current tools.
2. Add the meal-logging tool to that array, leaving the other entries as they are.
3. `POST` the modified array back.

Starting from the fetched array carries along the toolset's `default_config` and `configs` and each custom tool's `permission_policy`. If those are dropped, the policy reverts to `always_allow` and the web tools come back on. The session must be `idle` for the update, so a running one is interrupted first. The stored agent is unaffected.